An IT manager at a game studio already runs a third-party product that routes the studio's model requests. He has heard that Anthropic ships a gateway and assumes he would have to replace his setup before developers can use Claude Code.

He can keep it. The Claude apps gateway, Anthropic's self-hosted gateway, is one choice, but Claude Code also works behind another LLM gateway that an organization runs itself, whether existing or third-party.

The condition is compatibility. His gateway has to expose at least one of three formats:

- Anthropic Messages, selected by `ANTHROPIC_BASE_URL`
- Amazon Bedrock InvokeModel, selected by `ANTHROPIC_BEDROCK_BASE_URL` with `CLAUDE_CODE_USE_BEDROCK=1`
- Google Cloud's Agent Platform (formerly Vertex AI) rawPredict, selected by `ANTHROPIC_VERTEX_BASE_URL` with `CLAUDE_CODE_USE_VERTEX=1`

It must also forward that format's required headers or body fields unchanged, since some Claude Code features stop working when the gateway strips them.